Agent-team teammates in Claude Code started taking their leader's model by default in version 2.1.234, released on August 17, 2026. A teammate got a different model only if its spawn named one. Someone searching `/config` for a way to set this will not find the old entry, because the same release removed the "Default teammate model" setting.